**Is there a way to add someone to my Anthropic organization from a script instead of clicking around?**

Yes. The Claude API has a Create Invite endpoint, `POST /v1/organizations/invites`, which belongs to the beta organization part of the API reference. It invites a user to join your organization by email. You send the person's email address and the role they should have, and the API responds with an invite object that has its own ID and a status such as `pending`. On plans that draw members from a finite pool of purchased seats, the invite uses up a seat automatically, and the request fails with a 400 error when no seat is free.